A freelance web developer, Tomás, keeps one login for his own projects and another for a client's organization. One morning he reopens yesterday's conversation while signed in with the other login, and the terminal stops him with a question.

That question arrived in Claude Code 2.1.339. The terminal now prompts before a conversation continues on a different account or organization than the one it started on. Tomás has three options: exit, change login, or continue in a copy of the conversation.

If he switches logins often and finds the interruption tiresome, the same release gave him two ways out. The dialog titled "This session belongs to another account" gained a "don't ask again" choice. An environment variable also turns the dialog off:

```bash
CLAUDE_CODE_DISABLE_ACCOUNT_DIALOG=1
```